Marcus, a backend developer at a trucking firm, had a working C# weather server connected to Claude for Desktop. To see which requests were arriving, he added one line, and the server broke:

```csharp
Console.WriteLine("Processing request");
```

His server is a Model Context Protocol (MCP) server that uses the STDIO transport, meaning it communicates over standard input and output. `Console.WriteLine()` and `Console.Write()` both write to standard output (stdout), and writing to stdout corrupts the JSON-RPC messages and breaks the server. A STDIO-based MCP server in C# must never use either method.

Marcus removes the line and searches the project for other calls to both methods. For diagnostics he switches to a logging library that writes to stderr or to files. The restriction is specific to STDIO; HTTP-based MCP servers can log to standard output.